After a routine script changed the model on her team's agent, Yuki noticed that its US-only processing setting had vanished. The script had sent only the new model id.

The cause is how Claude Managed Agents (beta) handles updates. On `agents.update`, the `model` object is replaced as a whole, not merged, so sending `model` without `inference_geo` clears the geography pin. An unpinned agent falls back to the workspace's `default_inference_geo`. To change the model id and keep the geography, Yuki restates the pin in the same call, using the Python SDK (`anthropic>=0.121.0`):

```python
import anthropic

client = anthropic.Anthropic()
BETAS = ["managed-agents-2026-04-01"]

agent = client.beta.agents.update(
    agent_id,
    model={"id": "claude-sonnet-5-5", "inference_geo": "us"},  # restate the pin
    betas=BETAS,
)
print(agent.model.inference_geo)
```

Printing the field afterwards confirms that the pin survived.